**What a listed Managed Agents session tells you**

Listing sessions with the Claude API's beta `GET /v1/sessions` endpoint returns more than identifiers. In a sample Managed Agents response, a session's agent configuration sits in `agent`, its token counts in `usage`, its mounted file and GitHub repository in `resources`, and its timestamps in `created_at`, `updated_at` and `archived_at`. Related IDs appear in `environment_id`, `deployment_id` and `vault_ids`. The same List Sessions object also carries `status`, `title`, `metadata`, `budget`, `async_tools`, `outcome_evaluations` and `stats`, along with an `id` such as `sesn_011CZkZAtmR3yMPDzynEDxu7` and `type: "session"`.